Sofia develops a control panel for a music conservatory's online lessons. Teachers want to steer the camera at the student's end, arrange the tiles in the gallery, and work with the webcam on their own desk. In the Zoom Windows Meeting SDK all three start at the same place: `IMeetingService` → `GetMeetingVideoController()`, which returns the `IMeetingVideoController`. Each is then a specialized sub-feature one level down, at Level 3.

For the remote camera, she calls `GetMeetingCameraHelper()` on the video controller. For video order in the gallery, she calls `GetSetVideoOrderHelper()`. For the local camera device, she calls `GetMyCameraController()`.

The hierarchy tree in the Zoom plugin's guide lists the Level 3 interfaces under the video controller as `IMeetingCameraHelper`, `ISetVideoOrderHelper` and `ICameraController`, and marks the last two as Windows.